The values `2026-10-21` and `experimental-claude-tag-2026-10-21` appear in the example request for Get Bundle, the beta Claude API endpoint that fetches one Claude Tag Bundle of Slack access. The value `experimental-claude-tag-2026-10-21` goes in a header typed as an array of AnthropicBeta values, named `anthropic-beta`. The bare date goes in a string header, named `anthropic-version`. Get Bundle treats both headers as optional.